Retaining data is mandatory for a Claude Platform workspace once the organization's own encryption key is attached to it. An organization deciding whether to attach a key to a workspace has to accept that condition for the workspace. The requirement belongs to customer-managed encryption keys (CMEK), with which Anthropic encrypts certain stored data using a key that the customer creates and controls.